**Region status types in Google-managed data controls**

`BetaGoogleManagedCMEKRegionStatus` and `BetaGoogleManagedStorageRegionStatus` each give one region's status in the Claude API's beta Google-managed data controls. The first applies to the `cmek` (customer-managed encryption key) control and the second to the `storage` (customer-owned storage) control. Each is discriminated by `type` and has five variants, among them not configured, pending and active:

```
BetaGoogleManagedCMEKRegionNotConfigured
BetaGoogleManagedCMEKRegionPending
BetaGoogleManagedCMEKRegionActive

BetaGoogleManagedStorageRegionNotConfigured
BetaGoogleManagedStorageRegionPending
BetaGoogleManagedStorageRegionActive
```